**Q: What's the overall order of operations for replacing the Amazon S3 bucket our Enterprise Frontier Safeguards workspaces write to? Short version, please.**

**A:** Enterprise Frontier Safeguards (EFS, in beta) handles a move between customer-owned S3 buckets in two stages:

1. Create the new bucket and connect it.
2. Open each workspace that uses the old bucket, select the new bucket, and save.

The selection is made per workspace, so repeat the second stage for every workspace on the old bucket. If your organization is on Claude Platform on AWS, ask your Anthropic account team before you change your bucket at all. Also respond to each workspace's open Safety Cases and wait for them to close first, because Anthropic might not read your response file otherwise. Keep the old bucket, and Anthropic's access to it, after the switch.